The no-added-cost result of a measured latency search is the fastest eligible configuration that costs no more per task than the baseline, the current setup of the Claude API workload. A configuration is a model, effort and thinking setting, and eligible means that it clears the quality bar, holds any limit on the second wait and fits the cost limit. This result shows what the changes give with no money added. Beside it sits the fastest of all eligible configurations, and the distance between the pair is what the extra dollars buy.